# Questions from a team lead about short Claude Academy courses

**We are thinking about using AI as a team rather than one person at a time. Is there a course on that?**
Yes. "Building effective human-agent teams (beta)" describes this as the move from single-player to multiplayer AI. It looks at the benefits of the shift and at how to get a team ready for it. The course is in beta and takes 45 minutes, with 5 lessons and 1 quiz.

**Our team lives in Slack. Which Anthropic product puts Claude there?**
Claude Tag brings Claude into a team's Slack workspace. Claude Academy teaches it in "Introduction to Claude Tag".

**What does the Claude Tag course teach, and how long is it?**
You learn where to hand Claude Tag work and how to steer and correct it, plus habits that help you and your team get more from it over time. It runs 2.5 hours across 11 lessons and 1 quiz.

**Two of our developers disagree about which Claude model and prompt to use. Can a course settle it?**
"Introduction to evals" gives them a method. An eval is an evaluation, and in this course you build a small one on your own data, then choose a Claude model and prompt from the evidence it produces. It has 4 lessons and 1 quiz and takes 1 hour.

**If I have only an hour, which of these fit?**
The human-agent teams course (45 minutes) or the evals course (1 hour). All three together take 4 hours 15 minutes, and all are at academy.claude.com.